An operations lead at an appliance maker has a device built in one country, shipped to another and sold in several. Asked about patent risk, he wonders why naming the main sales market is not enough. The `fto-triage` skill in the ip-legal plugin of Anthropic's claude-for-legal repository, which takes a first look at potentially blocking patents, asks a wider question at intake: "Where will it be made, used, sold, offered for sale, imported?"

The skill gives its reason in the same question. Making, using, selling, offering for sale and importing are each a separate infringing act under 35 U.S.C. § 271, so the location of each one matters. The operations lead should therefore name the place for every activity. If he specifies no jurisdiction, Claude defaults to the US.